**A per-model breakdown after each run**

Tomás runs a nightly code-review agent written with the TypeScript Agent SDK. His manager wants to see how much work and money each model accounted for, and Tomás has been guessing from the length of his logs.

Result messages already return per-model usage statistics, described by the `ModelUsage` type. Eight of its numeric fields are required: `inputTokens`, `outputTokens`, `cacheReadInputTokens`, `cacheCreationInputTokens`, `webSearchRequests`, `costUSD`, `contextWindow` and `maxOutputTokens`. Tomás can build a report row from any of them without checking for `undefined`:

```typescript
function row(model: string, u: ModelUsage): string {
  return `${model}: ${u.inputTokens} in, ${u.outputTokens} out, ` +
    `${u.webSearchRequests} searches, ~$${u.costUSD}`;
}
```

The dollar figure needs a label in the report. `costUSD` is a client-side estimate, so Tomás should present it to his manager as an estimated cost.